# Questions and answers: what goes into an MCP log message

These answers concern Logging in the Model Context Protocol (MCP), a feature deprecated as of protocol version `2026-07-28` in which servers send structured log messages to clients.

**Which level fits routine events?** Function entry and exit points are detailed debugging information, so they use `debug`. Progress updates on an operation are general information and use `info`. A configuration change is normal but significant, which is `notice`. Use of a deprecated feature is a warning condition and takes `warning`.

**How do the four failure levels differ?** An operation that fails is an `error`. A failing system component is `critical`. When action must be taken immediately, as when data corruption is detected, the level is `alert`. The level `emergency` means that the system is unusable, as in a complete system failure.

**What is forbidden in a message?** Three kinds of content MUST NOT appear: credentials or secrets, personal identifying information, and internal system details that could aid attacks.

**What is recommended for servers?** A server SHOULD strip sensitive information, name its loggers consistently, supply relevant context in the `data` field, and rate limit what it sends. For security, implementations SHOULD rate limit messages, validate every data field, control who can access logs, and monitor for sensitive content.

**Must a client show the messages?** No. Presenting them in the UI, adding filtering or search, showing severity visually and persisting them are all things a client MAY do.